`thread.messages` tells you how to retry when `send_message` or `stream` fails on an Anthropic Ruby SDK message thread (beta). If it is longer than before the call, the thread kept your message, so call `send_message` with no messages; sending the message again would repeat it. Otherwise, make the same call again.

```ruby
msg = {role: :user, content: "Name one thing to see in Lisbon."}
before = thread.messages.length
begin
  reply = thread.send_message(msg)
rescue StandardError
  reply = thread.messages.length > before ? thread.send_message : thread.send_message(msg)
end
```